**Same settings, but one reply skipped thinking entirely**

*Two streamed requests to `claude-opus-5-6`, both with `thinking={"type": "adaptive", "display": "summarized"}`. One had a thinking block and the other went straight to text. Was my parameter ignored?*

Your parameter worked as designed. Adaptive thinking in the Claude Messages API means that Claude determines whether to think, so a stream with no thinking block is a valid result. The order is predictable when thinking does happen: the thinking block streams first and the text block comes after it. Code that hard-codes the answer at index 1 would therefore fail on replies without thinking. Read the block type from each `content_block_start` event, and accept either a thinking block followed by text or text with no thinking before it.